A gap of hours between two plant events can vanish inside a confident causal claim when records from different systems are merged without reconciling their clocks. That does not make any system wrong: historian, manufacturing execution (MES), enterprise resource planning (ERP) and maintenance timestamps differ because they respond to different questions. This is the position of the time-alignment reference for `root-cause-capa`, a skill in Anthropic's Claude for Manufacturing plugin.